`autoUpdatesChannel` is the Claude Code setting that chooses which release channel background auto-updates and `claude update` follow. It takes one of two strings. `"latest"` follows the most recent release. `"stable"` follows a version that is typically about one week old and skips releases with major regressions. When the key is unset, Claude Code follows `"latest"`. Homebrew installs ignore the key.

```json
{
  "autoUpdatesChannel": "stable"
}
```